The `model` parameter of the advisor tool (Claude Messages API, beta header `advisor-tool-2026-03-01`) names the advisor, the higher-intelligence model that the request's executor model consults for a plan or course correction. Not every combination is allowed: the ID must form a valid pair with the executor. The parameter also sets the price, because advisor calls are billed at the rates of the model it names.

```json
{"type": "advisor_20260301", "name": "advisor", "model": "claude-opus-5-6"}
```